**Q: Key's loaded in my SSH agent. Why can't Claude Code's sandboxed Git use it?**

The Bash sandbox in Claude Code, which restricts what Claude's shell commands can access, blocks the SSH agent's socket by default. A sandboxed `git fetch` or `git push` can't reach the agent, whatever keys it holds, so use a key file instead.

The key file also has to be readable inside the sandbox. Claude Code v2.1.341 and later hide most of `~/.ssh` by default, so add the key file and any `~/.ssh/config` file to `sandbox.filesystem.allowRead` in `~/.claude/settings.json`. Be aware that this lets every sandboxed command read that key.